A platform that already knows the zero data retention (ZDR) requests for downloading Anthropic's eligibility list can use those same requests when it offers Enterprise Frontier Safeguards (EFS). The expected practice is one download per version, with that version's ID kept on record. Being approved and accepting the EFS terms are what give the platform access to the eligibility list for EFS onboarding.